`/claude-tag-troubleshoot:debug-plugins` is the command included in claude-tag-troubleshoot, the Claude Code plugin for setting up and debugging @Claude. It runs the plugin's `debug-plugins` skill against the current session and reports findings with specific fixes. The full form and the short form are:

```
/claude-tag-troubleshoot:debug-plugins
/debug-plugins
```